**How long does the login code in the Claude pane last? I stepped away mid-sign-in in Excel and now it says Start over.**

It lasts 10 minutes. In Claude for Microsoft 365, the Office add-in that is in early access in Claude for Government, selecting **Log in** makes the pane show a short code and opens the Claude for Government sign-in page in your default browser. The code is valid for 10 minutes, and after that the pane offers **Start over**, which is what you are seeing. During the browser sign-in, you compare the code shown there with the one in the pane before selecting **Approve**.